**Matching a redirected command against a Claude Code permission rule**

A command like `python script.py > output.txt` writes its output to a file through a redirection. Starting September 23, 2025, Claude Code could match such a command against the rule `Bash(python:*)` despite the `> output.txt` part. The change, made in version 1.0.123, was support for output redirections when matching Bash permission rules.